An API designer who spent years writing OpenAPI documents joins a Model Context Protocol (MCP) project. She remembers needing a special keyword just to say a field could be empty, and she wonders whether MCP tool schemas have a dialect of their own.

SEP-2106, an MCP proposal created on 2026-01-06 and now Final, uses that history as precedent. OpenAPI 3.0 used an "extended subset" of JSON Schema with custom restrictions, such as requiring `nullable: true` instead of allowing `"null"` as a type. OpenAPI 3.1 accepted breaking changes to align fully with JSON Schema 2020-12, and gained better tooling compatibility and less ecosystem confusion.

MCP's parallels were an `inputSchema` limited to specific fields, no `oneOf` or `anyOf`, and object-only `structuredContent`. SEP-2106 loosens all three, so she can write standard JSON Schema 2020-12, keeping `type: "object"` on `inputSchema`. Pre-SEP clients may reject the new keywords or non-object results.